A CAD add-on lets Claude Opus 5.6 export parts lists through a `write_file` tool that takes `path` and `contents`. During review, a teammate notices that the project folder holds a symlink to a shared drawings directory and asks whether an export could land there. The author answers that every input is checked against the tool's schema.

That check does not settle the question. On the Claude API, a path inside a tool input is untrusted model output, and schema validation confirms only that it is a string. A path can leave the project root through `..` segments, by being absolute, or by following a symlink like this one. Resolve the path in Python and reject escapes before any write:

```python
ROOT = Path.cwd().resolve()
target = (ROOT / args["path"]).resolve()
escapes = not target.is_relative_to(ROOT)
```

Here `args` is the `input` of Claude's `tool_use` block.